**Audit questionnaire: grant acceptance for a self-hosted Claude Managed Agents deployment**

Use these questions to review an OAuth authorization server and an MCP server that serve agents through workload authorization grants. A grant is a JWT that the deployment signs and exchanges for an access token.

**1. What happens when the same grant arrives a second time?**
Passing answer: it is refused, because its `jti` is no longer new.

**2. Are the audience and expiry of each grant examined?**
Passing answer: the authorization server finds its own issuer URL in `aud` and confirms that `exp` hasn't passed.

**3. Does this authorization server also issue the deployment's single sign-on tokens?**
If it does, the administrator must have obtained the `audiences` from the deployment's `auth.issuers` entry and must keep those values out of agents' tokens. Without that separation, an MCP server could call the deployment's API.

**4. Could a token surface in what the MCP server returns?**
Inspect tool results and tool descriptions. Tokens belong in neither.

**5. What evidence supports the grant checks?**
"The operator's tests passed" is a partial answer. Those tests try only the `agent_id` check, expecting `invalid_grant`, and the `scope` check, expecting `invalid_scope`. Question 1, question 2, and every other untested check need confirmation in the server's configuration.

**6. Has anyone sent the MCP server bad tokens?**
Ask for two results: a working token with two letters near its end swapped, and a valid token meant for another audience. Both must have received `401`.